An online auction house runs a listing agent and a payout agent, and both call the same internal tool gateway. The gateway's logs show a single caller, so its owner can't let one agent issue payouts while the other only edits listings.

Agent identity on self-hosted Claude Managed Agents addresses this. The Managed Agents server can sign a short-lived JSON Web Token (JWT) that names one agent, and it sends that token with the agent's MCP calls. The receiver, which is an MCP server or a gateway, checks the token against public keys that the auction house publishes. With the agent's name verified, the receiver can give each agent its own access. Have the gateway accept an agent's tokens before that agent starts to send them, or its calls can fail.